Adding `-s` and a version number after `sh` makes the `ant` install script install that version of the CLI. `ant` is the command-line tool for the Claude API, and its versions are listed on the GitHub releases page at github.com/anthropics/anthropic-cli/releases. For version 2.24.0, the command reads:

```bash
curl -fsSL https://platform.claude.com/install/ant.sh | sh -s 2.24.0
```